The 1-hour TTL, written `ttl: "1h"`, is the longer time-to-live option for Claude API prompt cache entries. For pre-warming, where a `max_tokens: 0` request writes the cache ahead of real traffic, it is the alternative to repeating that request at least every 5 minutes as the default cache demands. The entry still expires eventually, so idle gaps longer than the TTL call for a re-warm, but those requests can be spaced much further apart.